When a teammate asks for a link to read about reducing wait time in a Claude API project, there is a published Anthropic resource devoted to that topic. It takes the form of a cookbook and is hosted on platform.claude.com. Its title is "Latency optimization on the Claude API", and the full link to pass along is https://platform.claude.com/cookbook/latency-optimization-latency-optimization.